`view` is the query parameter of List Memory Versions (a beta Claude API endpoint on Amazon Bedrock) that decides whether each memory version includes its `content`. List operations default to `view=basic`, so a request that omits the parameter receives `content: null`. Anthropic's example call omits it, and the digest and size fields still hold values:

```json
"content": null,
"content_sha256": "ba7936d94c84d948a2232088f78228f175df6a8353b2d5bc9228eee5794a0024",
"content_size_bytes": 28
```

Choosing `view=full` includes the text and caps a page at 20 versions. `content` stays `null` for deleted or redacted versions.